Whenever the tone of a museum's exhibit-guide assistant needs adjusting, its developer builds a whole second assistant with the new wording and swaps the stored ID by hand. The list of near-duplicates keeps growing.

Claude Managed Agents has an update call for this. An agent is the reusable object holding model, system prompt and tools, and it is meant to be created once and referenced by ID. In the Java SDK, pass that ID as the first argument of `client.beta().agents().update`. The second argument is an `AgentUpdateParams`, imported from `com.anthropic.models.beta.agents`, which carries the agent's current version and the fields to change:

```java
import com.anthropic.models.beta.agents.AgentUpdateParams;

var updatedAgent = client.beta().agents().update(agent.id(), AgentUpdateParams.builder()
    .version(agent.version())
    .system("You are a friendly museum guide. Keep answers short.")
    .build());
```

Because each version is immutable, this change to the system prompt becomes a new version of the agent.